**Amazon Bedrock and other earlier provider selections on Claude for Government devices**

A cloud provider selection, such as Amazon Bedrock, made earlier in a user's environment or Claude Code settings stays in effect on a device set up for Claude for Government whenever Claude Code has no gateway sign-in for that user. This happens, for example, before the first sign-in or after a sign-in expires. In those periods Claude Code uses the selected provider and does not require the gateway sign-in. Administrators should remove the provider selection from these devices. Claude Code in Claude for Government is in early access.